Anthropic's data use terms govern customers who use Claude through Claude Platform on AWS. Under this offering, Anthropic is the data processor for inference inputs and outputs, meaning what is sent to a Claude model and what it returns. AWS has a separate role under the marketplace model: it processes billing metadata and identity metadata.